**Which SDK version types these settings**

Code that writes settings against the types of the Claude Agent SDK for TypeScript depends on the release in which each field was added. Version 0.3.314 is the one that brought `permissions.blockWritesOutsideWorkingDirectories`. Version 0.3.312 came earlier and supplied `permissions.disableAutoMode`, `useAutoModeDuringPlan`, `skipAutoPermissionPrompt` and `autoMode`. The type that received all of these fields is `Settings`.